**Suppose I'm writing a skill about Claude Code hooks. What helper files would make sense in it?**

The skill-development skill in the plugin-dev plugin works through this case as its planning example for Claude Code plugins. Its analysis starts from the observation that developers repeatedly need to validate hooks.json and to test hook scripts.

Two utilities follow from that need: `scripts/validate-hook-schema.sh` and `scripts/test-hook.sh`. The example also adds a reference file, `references/patterns.md`, for detailed hook patterns. Putting those patterns in a separate file avoids bloating SKILL.md, the skill's required main file of metadata and instructions.